An IT analyst at a publishing house is building an inventory of access groups and wants to know which details Terraform can report back about each one, including when it was made and last changed. In the Anthropic Terraform provider (public beta), the `anthropic_beta_rbac_group` resource manages an RBAC (role-based access control) Group and exposes five read-only attributes.

The `id` attribute is the RBAC Group's ID. The `created_at` and `updated_at` attributes are strings holding RFC 3339 timestamps of when the group was created and when it was last updated. The `role_ids` attribute lists the RBAC Role IDs attached to the group, and `source_type` tells how the group was created. He can read all five for his inventory but can't set them; the arguments he can write are `name` and `deletion_protection`.